Handover notes for a ferry-timetable chatbot contain two unanswered questions about the Claude Opus 5 setting. The first asks what kind of name `claude-opus-5` is and how it relates to a specific version of the model. The second asks how long the model will remain on offer. The departing developer assumed one page would settle both and left a single blank for the link.

Claude Platform treats these as separate subjects. The naming question goes to "Model IDs and versioning" (https://platform.claude.com/docs/en/about-claude/models/model-ids-and-versions), which explains how model IDs, aliases and pinned snapshots work. The longevity question goes to "Model deprecations" (https://platform.claude.com/docs/en/about-claude/model-deprecations), which gives lifecycle status and retirement commitments for each Claude model. The notes therefore need two links. Beside the second, the team can record that Claude Opus 5 is Active (legacy), with retirement not sooner than July 24, 2027.